**Q: We've been running the morning pulse for a while, and last night Claude couldn't write to the Open work page. My understanding is that it still locates the dashboard by title and gives us the link. Correct?**

That matches the instructions. The `morning-plant-pulse` skill in Claude for Manufacturing writes a `## Dashboards` line on the Open work page for the link to the site's Operations Command Center dashboard. When that page can't be written, the skill tells Claude to do three things: find the dashboard by its exact title, report the URL, and say that the link was not saved. The title follows the pattern *"<Site>: Operations Command Center"*. If the dashboard was renamed, the title lookup cannot find it, so a new one is created and Claude is told to say so.